When Claude's on-demand compaction (the beta summarization feature, header `compact-2026-09-04`) returns empty `content`, the remedy depends on what went wrong. A tool call in place of the summary is fixed by `instructions` forbidding tool calls, and it shows up as `stop_reason` `"tool_use"`. A truncated summary needs a higher output limit, and it is reported as `"max_tokens"`, the same name as the parameter to raise. A request too full to fit the summarization prompt needs fewer messages or shorter `instructions`, and its value is `"model_context_window_exceeded"`.